**Q: Our AI security server already sees prompts through Claude inference hooks. Would the Compliance API add anything?**

It would, because the two work at different times and on different data. Inference hooks act inline: your organization's AI security server receives each governed prompt before inference and can deny it in real time. That makes them a control point in the request path.

Anthropic's Compliance API is for retrieval after the fact, so it can't stop a prompt. What it adds is richer data, such as organization settings and full non-text files. Keep inference hooks for real-time decisions on governed prompts, and call the Compliance API when you need to look back at records or fetch that richer data.